A developer at a small advisory firm has been asked to find a worked example of how Claude could be equipped to value companies and weigh investment risk. She wants something she can open and read.

Anthropic's claude-cookbooks GitHub repository contains such an example: the custom skill `creating-financial-models`, at `skills/custom_skills/creating-financial-models/SKILL.md`. Skills are organized packages of instructions, executable code and resources that give Claude specialized capabilities for specific tasks. This one is titled "Financial Modeling Suite" and is meant for investment analysis, valuation and risk assessment.

Its file opens with this header:

```
---
name: creating-financial-models
description: This skill provides an advanced financial modeling suite with DCF analysis, sensitivity testing, Monte Carlo simulations, and scenario planning for investment decisions
---
```

The description names the four capabilities: discounted cash flow (DCF) analysis, sensitivity testing, Monte Carlo simulations and scenario planning.